**Questions and answers: Zoom Phone scopes that cover more than one endpoint**

*Where is the endpoint-to-scope mapping kept?*
The Zoom plugin for Claude holds it at `partner-built/zoom-plugin/skills/oauth/references/granular-scopes.md` in the anthropics/knowledge-work-plugins repository. The file consists of tables that match Zoom API endpoints to granular OAuth scopes, which are per-operation permission strings, and it cites developers.zoom.us/docs/integrations/oauth-scopes-granular/, Zoom's own page on the subject.

*Does every Zoom Phone endpoint have a scope of its own?*
No. Among the Monitoring Groups endpoints, "Remove a member from a monitoring group" and "Remove all monitors or monitored members from a monitoring group" are both listed under `phone:delete:monitoring_group_member:admin`, and both under `phone:delete:monitoring_group_member:master`. Single removal and bulk removal share the scope.

*Do the other member endpoints share a scope?*
They do not. "Get members of a monitoring group" is listed with `phone:read:list_monitoring_group_members:admin` or `:master`, and "Add members to a monitoring group" is listed with `phone:write:monitoring_group_member:admin` or `:master`.

*Where does sharing occur in Outbound Calling?*
It occurs twice at each of the four levels (account, site, user and common area). One read scope is used for getting the countries and regions and also for listing the exception rules. One update scope is used for updating the countries or regions and also for updating an exception rule.

*Which Outbound Calling scopes map to just one endpoint?*
The write and delete scopes do. At each level, the write scope adds an exception rule and the delete scope deletes an exception rule.